Halfway through a large job is too late to put a first spending cap on a Claude Managed Agents (beta) session. An existing session can't be given one, so the cap belongs in the request that creates the session. It then covers the session's spend with dynamic workflow runs included, which matters because each agent in a run uses tokens. The feature is the session budget, and its `max_list_cost.amount` counts cents: write `"25000"` for $250.00 (it isn't $25,000) or `"500"` for $5.